140,000 users spread over 111 countries is the reach that Anthropic's case study reported for one Claude Platform customer. Those users were creating AI applications by describing them in natural language, without needing any coding experience. The platform that served them was ChatAndBuild, an AI-powered no-code app development service located in Europe.